**Q: I wrote a very detailed design doc with pseudocode for my MCP proposal. Surely that's enough for acceptance, and real code can come later?**

A: It isn't enough. A Model Context Protocol Specification Enhancement Proposal (SEP) cannot be accepted without a working prototype, and neither pseudocode alone nor a design document without code qualifies. Any one of these forms does:

- an implementation in an official SDK, as a branch or fork;
- a standalone proof of concept of the key mechanics;
- integration tests that exercise the proposed behavior;
- a reference server or client.

Production quality is not required. The prototype should still show that the core functionality works as described, and reviewers should be able to run it from setup instructions you include.